A developer has a backlog of tickets and a large codebase. She asks whether anyone has gone beyond AI suggestions and let an agent take a ticket and do the work.

Some Atlassian customers have, according to Anthropic's Atlassian case study. Many of Atlassian's customers are software and IT teams, and Claude handles their code review and code generation. That work often calls for reading across large repositories. The case study says some of these customers go further: they hand a ticket in Jira, one of Atlassian's products, straight to a Claude-powered agent, which picks up the work and carries it out. The study describes this as something some customers do, and it does not claim that all of them work this way.